**Q: Our notes say User Profiles are beta-only in Anthropic's Python SDK. Should we still treat them that way?**

Those notes are out of date. Version 1.16.0 of the Anthropic Python SDK, released on 2026-10-20, made User Profiles generally available. Two releases soon built on that. Version 2.1.0 (2026-10-21) added enforcement status, enforcement actions and a filter to user profiles. Version 2.4.0 (2026-11-02) added the `user_profile_id` field to External Keys and to Workspaces. For planning an upgrade, 1.16.0 is the minimum for the generally available resource, 2.1.0 for the enforcement additions, and 2.4.0 for `user_profile_id` on External Keys and Workspaces.